Twenty Claude models are named for an agent that thinks between tool calls and keeps its reasoning across turns. They are `claude-fable-5-2`, `claude-mythos-5-2`, `claude-fable-5-1`, `claude-mythos-5-1`, `claude-fable-5`, `claude-mythos-5`, `claude-mythos-preview`, `claude-opus-5-6`, `claude-opus-5-5`, `claude-opus-5`, `claude-sonnet-5-6`, `claude-sonnet-5-5`, `claude-sonnet-5`, `claude-haiku-5-5`, `claude-haiku-4-5-20251001`, `claude-opus-4-8`, `claude-opus-4-7`, `claude-opus-4-6`, `claude-sonnet-4-6` and `claude-opus-4-5-20251101`. Two of the IDs carry a date suffix: the Haiku 4.5 and Opus 4.5 entries. Together they make up the supported models for "Build an agent that thinks across tool calls," Anthropic's inventory agent tutorial for Claude Platform.